*Online Policy Group v. Diebold*, 337 F. Supp. 2d 1195 (N.D. Cal. 2004), *Stephens v. Clash*, 796 F.3d 281 (3d Cir. 2015), and *Lenz v. Universal*, 801 F.3d 1126 (9th Cir. 2015) are offered together as support for the statement that bad-faith DMCA takedowns have led to lawsuits the senders lost. The statement and its citations come from the loud gate, the pre-delivery warning in send mode of the takedown skill in Anthropic's claude-for-legal ip-legal plugin.